Lucía, a data engineer, added a Claude plugin, a package of skills, connectors, commands and agents saved to her account. When she uses Claude Code on her laptop, parts of it run commands there. In an ordinary chat in claude.ai, those parts seem to do nothing, and she suspects a broken install.

Nothing is broken. The parts in question are the plugin's agents and hooks, which run code. They can run commands on her computer when Claude Code runs there, and in Cowork sessions on her computer. Chat skips agents and hooks. The one exception is a conversation with the unified Claude experience, which combines chat and Cowork.

When she wants the agents and hooks to work, Lucía uses Claude Code, a Cowork session on her laptop, or a conversation with the unified Claude experience.